`agent.tool_use` and `agent.mcp_tool_use` are the Claude Managed Agents events for built-in and MCP tool calls. When their `evaluated_permission` is `"ask"`, the call is paused until the client sends `user.tool_confirmation`. A loop that handles only `agent.custom_tool_use` leaves such calls unanswered, so it needs this extra TypeScript branch (beta namespace), where `approve` is your function:

```typescript
case "agent.tool_use":
case "agent.mcp_tool_use":
  if (event.evaluated_permission === "ask") {
    await client.beta.sessions.events.send(session.id, {
      events: [{
        type: "user.tool_confirmation",
        tool_use_id: event.id,
        result: (await approve(event)) ? "allow" : "deny",
      }],
    });
  }
  break;
```